A platform engineer runs long unattended jobs through `claude -p` and the Agent SDK on a small build machine, and she has a habit of restarting them to keep memory down. Her teammate sees similar growth after resuming terminal sessions with many MCP servers connected.

Updating Claude Code addresses both cases. Version 2.1.336, dated December 3, 2026, improved memory use in these situations:

- terminal sessions that were resumed
- sessions with many MCP servers
- sessions with Remote Control turned on
- longer `claude -p` runs and longer Agent SDK sessions
- conversations that have been compacted
- the `/usage` command

Before adding more restart logic, she should check which release is installed:

```bash
claude --version
```

A version older than 2.1.336 predates these memory improvements.